Priya runs platform observability at a logistics company. Her organization has registered a place where Claude sends OpenTelemetry data, and a newly created workspace needs to join that destination's list while a retired one should come off.

The Claude beta API keeps a workspace list on each telemetry destination, with three calls for it. She first reads the current list, which comes back with the newest entry first:

```
GET /v1/organizations/telemetry_destinations/{destination_id}/workspaces
```

Then she adds the new workspace and removes the old one. Each call handles a single workspace, and both use the same path:

```
POST   /v1/organizations/telemetry_destinations/{destination_id}/workspaces/{workspace_id}
DELETE /v1/organizations/telemetry_destinations/{destination_id}/workspaces/{workspace_id}
```

`POST` puts the workspace on the list, and `DELETE` takes it off.